Developers adding Pine Labs checkout to a project built on Django, Flask, FastAPI, Express, Next.js or Gin can have Claude generate the integration code and fetch the relevant API reference from the live OpenAPI specs. The stack is detected by reading the project's dependency files, and the developer reviews the generated code before it is applied. These integration tools belong to the Claude marketplace plugin Pine Labs Payments Assistant.